Four situations justify de-escalating a support issue that was previously escalated. In the first, the root cause is identified and support can resolve it. In the second, a workaround gets the customer unblocked. The third is an issue that goes away on its own, and the fourth is new information that changes how severe the problem is judged to be. This list of de-escalation triggers comes from the customer-escalation skill in Anthropic's customer-support plugin, published in the anthropics/knowledge-work-plugins repository on GitHub.